**The pdf example skill**

`pdf` is a skill in Anthropic's skills repository (github.com/anthropics/skills) that shows how a skill for Claude can include scripts. It has three kinds of material: instructions, two reference files covering less common tasks, and a `scripts/` folder. Claude runs the scripts in that folder to fill forms and extract tables. Anyone writing a custom skill with code can read it as a working example.